An unsupported model is one reason a Claude Managed Agents session can't be created with async tools; the feature may also not be offered to the caller or for that session's configuration. All of these produce the same signal, a 400 with `error.details.error_code: "async_tools_unsupported"`. The fallback is a second create request without `async_tools`, shown here in Python:

```python
session = client.beta.sessions.create(
    agent=AGENT_ID,
    environment_id=ENVIRONMENT_ID,
)
```

In that session the agent waits for tool results before it does anything else.